An app that builds its opening request in one function and its follow-ups in another can easily drop settings along the way. If the opening call asks the Claude Messages API to retry refusals on a second model, the follow-up function should ask for the same thing. That means two items on every later request: the `fallbacks` field and the beta value, such as `server-side-fallback-2026-07-01`. Both belong to server-side fallback, a beta feature whose header goes out with each request.